**Our staff are on virtual desktops, and some browsers are locked down by policy. Could that explain the constant Claude for M365 sign-in prompts?**

Yes, both are likely causes, because the Claude for M365 add-in saves the sign-in in storage on the device.

On the browser side, look for a setting or policy that clears site data on exit, or one that uses temporary profiles. Either is likely to remove the sign-in each time the browser closes.

On desktop, check whether the virtual desktop keeps the user profile. One that does not is likely to remove the sign-in. The same goes for any cleanup that deletes Office's add-in storage, so review your cleanup routines as well.